The operations engineer at a video analytics company sees storage use climbing in the cluster. Hundreds of agent sessions were started to summarize footage logs, then left untouched. She had read about a 7-day cleanup of idle sessions and expected the space back by now.

That 7-day rule belongs to Docker Compose. Her company runs self-hosted Claude Managed Agents on Kubernetes, where a session's volume stays until the session ends or passes an idle limit that you set. The volume is the per-session `/workspace` storage where the agent keeps its files.

A stopped sandbox doesn't mean the storage was released. Sandboxes stop when their session is idle, and the volume remains so the next sandbox finds the same files. To reclaim space on Kubernetes, she can set an idle limit that fits how long analysts leave sessions alone, end sessions that are finished, or remove a session's volume.